Which permissions should a developer's sign-in ask for? An engineer at a game studio faces that question while letting teammates log in from their shells to a self-hosted Claude Managed Agents server that runs playtest-summary agents. He is tempted to copy a list from another internal app.

The right list comes from the token's audience. The issuer entry, the identity provider's block under `auth.issuers` in the settings file, has an `audiences` field with the values that a token's `aud` claim can carry. Its `login_scopes` field lists the scopes that the provider needs in order to issue a token whose `aud` claim is in that list:

```yaml
audiences: [api://cma-server]
login_client_id: 0oa1b2c3d4e5f6g7h8i9
login_scopes: [openid, cma-server.access]
```

So he finds out which scopes make his provider issue a token for `api://cma-server`, puts those in `login_scopes`, and restarts the servers.